**Before and after: adding copies and an advisor to a lead agent (Python SDK)**

This starting definition for Claude Managed Agents (beta, header `managed-agents-2026-04-01`) assumes that a reviewer agent and a test writer agent were created earlier:

```python
lead_agent = client.beta.agents.create(
    name="Engineering Lead",
    model="claude-opus-5-6",
    system="...",
    tools=[{"type": "agent_toolset_20260401"}],
    multiagent={
        "type": "multiagent_20261001",
        "subagents": {
            "type": "enabled",
            "predefined_agents": [
                {"type": "agent", "id": reviewer_agent.id},
                {"type": "agent", "id": test_writer_agent.id},
            ],
        },
    },
)
```

The team wants two additions: the lead should hand work to copies of itself, and it should get a stronger model's opinion on difficult steps. The `multiagent` argument becomes:

```python
multiagent={
    "type": "multiagent_20261001",
    "subagents": {
        "type": "enabled",
        "predefined_agents": [
            {"type": "agent", "id": reviewer_agent.id},
            {"type": "agent", "id": test_writer_agent.id},
            {"type": "self"},
        ],
    },
    "advisor": {"type": "enabled", "model": "<model id>"},
},
```

Notice the different placement. `{"type": "self"}` is a list entry, because copies of the lead take on delegated work. The advisor, a model consulted for guidance while the lead keeps working, stands beside `subagents` as a separate setting. The primary thread, where the lead runs, can consult it mid-turn, and no other thread can.

Session-level agent configuration overrides now affect more than one agent. When a session is created with them, the lead and its `self` copies receive them, while the reviewer and the test writer, being referenced by ID, do not.

A copy is not a continuation of the lead's conversation. It runs in its own session thread, with a separate event stream and history. It does share the sandbox, the filesystem and the vault credentials with every other agent in the session.

Neither `multiagent_20261001` nor advisor models are available on Amazon Bedrock.